**Q: A ticket's priority is low, high, or simply unknown (null). What's the right schema for that on Claude Sonnet 5.6?**

Because the field uses `enum`, write it with `anyOf` and a null branch:

```json
"priority": {
  "anyOf": [
    {"type": "string", "enum": ["low", "high"]},
    {"type": "null"}
  ]
}
```

That form is the one to use in a structured-outputs schema whenever the field has `enum`, `const` or `allOf`. A plain field without those keywords only needs a type list:

```json
"assignee": {"type": ["string", "null"]}
```

Stay away from OpenAPI's `nullable`. It isn't part of JSON Schema, and on Claude Sonnet 5.6 and Claude Opus 5.6 it returns a 400 from the Claude API.